# Worked example: repairing a draft Agent Skill for PDF text

A developer drafts an Agent Skill, meaning a `SKILL.md` file of instructions for Claude, to pull text out of PDFs with Python. The draft sets `name` to `Claude PDF Helper`, leaves `description` blank, and opens with a paragraph of background. Both fields are required in the YAML frontmatter, and both have problems.

**The name.** `Claude PDF Helper` uses capitals and spaces, while only lowercase letters, numbers, and hyphens are allowed. Lowercasing it would not be enough, since `claude` is a reserved word, as is `anthropic`. The developer picks `processing-pdfs`, which also stays within the 64-character maximum and has no XML tags.

**The description.** An empty value is not permitted. The developer writes: "Extracts text from PDF files. Use when the user needs the text content of a PDF." That wording says what the Skill does and when it applies, includes no XML tags, and is far below the 1,024-character maximum.

**The body.** The draft spends roughly 150 tokens explaining what the PDF format is, noting that a library is required, recommending pdfplumber, and mentioning installation with pip. The developer replaces it with about 50 tokens:

````markdown
## Extract PDF text

Use pdfplumber for text extraction:

```python
import pdfplumber

with pdfplumber.open("file.pdf") as pdf:
    text = pdf.pages[0].extract_text()
```
````

This version relies on Claude already having information about PDFs and libraries. What remains is the choice of library and the code that opens `file.pdf` and extracts the text of its first page.